**Q: If I never set a permission mode in the TypeScript Agent SDK, which one does my session use? Always `default`, right?**

Not always. The `permissionMode` option of `query()` sets the permission mode for the session, and the option's own default is `undefined`. The session starts in `default` mode only when you omit the option and nothing else sets a mode. A `permissions.defaultMode` setting is one thing that can set it, so an omitted option doesn't guarantee `default`.

To state the mode in code, pass it explicitly. This example selects plan mode:

```typescript
import { query } from "@anthropic-ai/claude-agent-sdk";

for await (const message of query({
  prompt: "Plan the refactor",
  options: { permissionMode: "plan" },
})) {
  console.log(message);
}
```

The option's type is `PermissionMode`.